**Q: We call Claude through InvokeModel on Amazon Bedrock. Does our `computer_20251124` setup survive the move to Claude Fable 5.2, and where does the beta value go?**

It survives. Amazon Bedrock is the one platform on which Claude Fable 5.2 accepts the earlier computer use tool, `computer_20251124`, and Claude Mythos 5.2 accepts it there too. With the InvokeModel API, the beta value belongs in the request body, inside the `anthropic_beta` array. The relevant fragment looks like this:

```json
{"anthropic_beta": ["computer-use-2025-11-24"]}
```

This allowance doesn't extend beyond Bedrock. On any other platform, Claude Fable 5.2 returns a 400 error for that tool, and you need the `computer_toolset_20260801` toolset instead.